**Q: If I use the 1M context window in Claude Code on a subscription, where does the cost land? I don't want a surprise charge.**

That depends on how your plan grants access to extended context, the 1 million token window. Where extended context is included with your subscription, its usage remains covered by the subscription. Where your plan reaches it through usage credits, the tokens are billed to usage credits.

For the `[1m]` variants, Opus 4.6 with 1M context is included on Max, Ultra, Team, and Enterprise plans, so it stays under the subscription there, while on Pro it's billed to usage credits. Sonnet 4.6 with 1M context is billed to usage credits on every subscription plan, including Max and Ultra.